`/plugin list` is a Claude Code command, added in version 2.1.163, that lists the plugins currently installed. It accepts two filters, `--enabled` and `--disabled`:

```
/plugin list
/plugin list --enabled
/plugin list --disabled
```

Version 2.1.163 also gave the `/btw` command a "c to copy" shortcut. That shortcut places the raw markdown of the answer on the clipboard, so the formatting is preserved when the text is pasted elsewhere.